"Three exits, one signature: what do I return where?" asks a developer porting an email tool to the Go SDK's beta tool runner for Claude. "It can be refused, it can fail, or it can succeed."

Every handler returns `(anthropic.BetaToolResultBlockParamContentUnion, error)`. In an approval-gated `send_email` tool, the two unhappy paths share a shape: an empty union plus a non-nil error. Success fills in `OfText` and returns `nil`.

```go
// denied
return anthropic.BetaToolResultBlockParamContentUnion{}, fmt.Errorf("denied by the user: %s", input.To)

// sendEmail failed
return anthropic.BetaToolResultBlockParamContentUnion{}, err

// sent
return anthropic.BetaToolResultBlockParamContentUnion{
    OfText: &anthropic.BetaTextBlockParam{Text: "sent to " + input.To},
}, nil
```

The denial belongs at the top of the handler, before `sendEmail` is called. That error reaches Claude as a `tool_result` with `is_error: true`.